**Which Claude models can I use when billing requests to a customer's organization?**

We run a mix of older and newer models and want to check coverage before adopting Linked billing.

**Answer:** Linked billing, in beta on the Claude API, supports twenty model IDs:

- Fable: `claude-fable-5-2`, `claude-fable-5-1`, `claude-fable-5`
- Mythos: `claude-mythos-5-2`, `claude-mythos-5-1`, `claude-mythos-5`, `claude-mythos-preview`
- Opus: `claude-opus-5-6`, `claude-opus-5-5`, `claude-opus-5`, `claude-opus-4-8`, `claude-opus-4-7`, `claude-opus-4-6`, `claude-opus-4-5-20251101`
- Sonnet: `claude-sonnet-5-6`, `claude-sonnet-5-5`, `claude-sonnet-5`, `claude-sonnet-4-6`
- Haiku: `claude-haiku-5-5`, `claude-haiku-4-5-20251001`

Compare the exact IDs that your code sends against this list. Two entries, `claude-opus-4-5-20251101` and `claude-haiku-4-5-20251001`, carry a date suffix.